Bartholomew, a copywriter on Claude's Pro plan, keeps a tally on a sticky note of how many messages he has sent, hoping to guess when he will be cut off. The tally is unreliable, since factors such as message length and attachments also affect his limits.

Claude shows consumption directly. Users on Pro, Max, Ultra, Team or seat-based Enterprise plans can open Settings > Usage, at claude.ai/settings/usage, to see progress bars for how much of their five-hour session limit and weekly usage limits they have consumed. Bartholomew can check the bars before starting a big job and throw away the sticky note. There is one exception to what appears on the page: on the Ultra plan, verified accounts won't see a five-hour session limit.